**What exactly does the Claude Tag connection check send to my gateway, and what answers pass?**

When you connect the gateway, the console sends two empty `POST` requests to its root address:

1. A token that's valid in every other way (your audience, Anthropic's issuer and signature, unexpired) but whose subject isn't your organization. Answer 401 or 403. Only your `tenant` or subject check can reject it.
2. A token for the **Control subject**, a reserved test identity in your organization that Anthropic uses only for this check. Answer 2xx.

Any other status from either request fails the check. If your gateway lists exact subjects, include the control subject in the list. A prefix or `tenant` check accepts it on its own, because it belongs to your organization. Either way, map it to no service.